The repository behind a seed-catalog company's gardening agent has three YAML files for containers, and the stack was launched under a project name of the team's own choosing. A new hire is about to restart it to enable uploads.

On a self-hosted Claude Managed Agents stack that runs on Docker Compose, the terminal gets set up before the steps that turn on the Files API (in preview). When a stack uses extra Compose files, `COMPOSE_FILE` lists every one of them, including `docker-compose.yml` and any `docker-compose.override.yml`. For a base file plus an egress file, the command is:

```bash
export COMPOSE_FILE=docker-compose.yml:docker-compose.egress.yml
```

The seed company also has an override file, so that name joins the colon-separated list. Because the project name is custom, the new hire exports it as `COMPOSE_PROJECT_NAME` in the same terminal. A stack with no extra files and no custom name skips both exports.